**Q: As I remember it, in Claude for Government you have to promote someone to Owner before they can be a tenant admin. My deputy is just a regular member. Is that still the process?**

That step is no longer needed. Claude for Government release 2026.11.19.1 changed the tenant portal's **Admins** page so that tenant administrators can make any active member a tenant administrator without first making them an Owner. Your deputy qualifies as long as they are an active member. The same release added a second route, which is adding a tenant administrator by email address. That option is available only until single sign-on is connected for the tenant.